Data and privacy admins gained the ability to manage one more setting with the Claude Code 2.1.273 release. This happened because an admin setting for Claude Code on the web was taken off the Claude Code page and placed under Data and privacy. The setting that was relocated is the one labeled "Share cloud sessions".